**Installation and configuration in the README template**

The plugin-dev command-development skill's README template for Claude Code slash commands says that a command is part of a plugin and is installed along with it:

```
/plugin install plugin-name
```

Under Configuration, the template describes an optional file at `.claude/command-name.local.md`. Its settings go in YAML frontmatter, the block between `---` lines at the top of a Markdown file:

```markdown
---
default_arg: value
enable_feature: true
---
```

Both `plugin-name` and `command-name` are placeholders for the real names.